**Q: We already have an escalation matrix and a style guide written up. Please tell me the corporate-legal setup will take those instead of making me retype everything?**

It is designed to take them. The cold-start-interview skill in Anthropic's corporate-legal plugin tells Claude to assume an answer already exists somewhere when a question covers material that is probably written down: a company description, playbook, escalation matrix, style guide, handbook, jurisdiction list or matter portfolio. In those cases Claude is to prompt for a link or a paste before asking you to type from memory. For anything longer than a sentence, the default ask is "Paste a link or a doc, or give me the short version."